**Name of the one-hour cache constant in Go**

*I guessed at a constant ending in a single "TTL1h" for Claude's prompt caching and can't find it. What's the real spelling?*

The name has "TTL" in it twice: `anthropic.CacheControlEphemeralTTLTTL1h`. It goes in the `TTL` field of a struct literal, and it makes the prompt cache entry last 1 hour in place of the default 5 minutes:

```go
System: []anthropic.TextBlockParam{{
    Text:         longSystemPrompt,
    CacheControl: anthropic.CacheControlEphemeralParam{TTL: anthropic.CacheControlEphemeralTTLTTL1h},
}},
```

TTL stands for time to live, the lifetime of the cached entry. When 5 minutes is enough, the Claude Go SDK has a shorter form, `anthropic.NewCacheControlEphemeralParam()`, which builds a marker with that default.